**Why hardcoding `"allow"` is off the table in a Ruby event loop**

Replying `"allow"` to each paused tool call would keep a Claude Managed Agents (beta) session moving, but you must never do it. Each pause calls for a real decision, made by a person you consult or by a rule you wrote, and the answer is `"deny"` whenever nobody is watching the run. That logic lives in your own code, in a helper with a name like `approve`, whose outcome sets `result` on the `user.tool_confirmation` event:

```ruby
events = [{
  type: "user.tool_confirmation",
  tool_use_id: event.id,
  result: approve(event) ? "allow" : "deny"
}]
client.beta.sessions.events.send_(session.id, events: events)
```